**Sizing `max_tokens` for extended thinking on the Claude API**

A generous `max_tokens` value is recommended for requests that use Claude's extended thinking, and very large values call for streaming, which delivers the response as a series of events. The allowance has to cover more than the visible answer: the reasoning that comes first draws on it too. That same reasoning takes up room in the context window and counts against rate limits. The tokens behind all three effects are Claude's thinking tokens.